Saving a Claude Cowork conversation as a skill makes a working workflow reusable. It suits the post-earnings model update, which is the same loop every quarter: pull the earnings release and call transcript, check them against the financial model, and get a brief of cells to review. Once the Cowork conversation works, the user saves it as a skill, and the next earnings print starts one click in.